**Who gets blamed for an unexpected Zapier charge**

Per-task billing means a Zapier connection can produce a monthly charge that a business owner never expected. An owner who finds such a charge, USD 70 a month in one illustration, holds the integration responsible. Anthropic's Small Business plugin takes the owner's side on this point in its build-connector skill, where the situation is listed as a gotcha under the name "a surprise Zapier bill."